For Managed Agents, effort is configured per session by overriding the agent's model settings. Per-message effort, the beta technique of appending a `system` message with a new `output_config.effort` value partway through a conversation, is not available in Managed Agents. On Claude Platform that technique is offered through the Messages API, and only on select models.